GitHub access in Cowork tasks with restricted network access was narrowed by Claude Desktop v5.11492.0 (2026-11-12) to two operations, clone and fetch. In those tasks, `git push`, Git LFS and SSH remotes no longer worked after the release. Deployments that use the organization's own model provider were the exception and saw no change.